**I'd assume the junior staff at JAKALA use Claude the most, since they do the grunt work. True?**

It turned out the other way. At JAKALA, the Milan-based data and AI company, directors and partners became the heaviest Claude users, ahead of junior staff. Anthropic's case study explains that JAKALA's Claude-based agents were absorbing the assembly work, so the value concentrated in the areas where senior expertise has the most impact. It names three such areas: client strategy, advisory and direction. Claude is widely available inside JAKALA, where Claude Enterprise is deployed to more than 3,000 employees, including data scientists, AI consultants, planners, platform engineers and corporate functions.